**Workflow agents: stopping one at a time**

Workflows in Claude Code can have several agents running at once. Claude Code 2.1.333, released on November 30, 2026, added a finer control over them: Claude gained the ability to stop one running agent of a workflow while the other agents continued. The stop applied to the chosen agent alone, so the rest of the workflow's agents kept working.